**Q: With Claude Models on Google Cloud (Anthropic managed), do I have to assemble that long request URL and sort out Google credentials by hand? And is the SDK support generally available?**

The SDK client does both jobs for you, and it's in beta. In Python and TypeScript the client is `AnthropicGoogleCloud`. It resolves your Google credentials, and it builds the base URL from your project, location, and workspace ID. For workspace routes, the base URL has this shape:

```text
https://claude.googleapis.com/v1/projects/{project}/locations/global/workspaces/{workspace}/invoke
```

You still supply the inputs: Application Default Credentials for an identity with `roles/claude.user` on the project, plus the project and workspace IDs. The client picks up those IDs from `ANTHROPIC_GOOGLE_CLOUD_PROJECT` and `ANTHROPIC_GOOGLE_CLOUD_WORKSPACE_ID`.